**Which permission lists deployment runs?**

*Listing runs is a list call, so `deployments.list`? This is on Claude Models on Google Cloud (Anthropic managed).*

It's `deployments.get`, even for the listing. Every read of deployment runs uses the permission that also fetches a single deployment, so `deployments.get` authorizes three routes:

```
GET /v1/deployment_runs
GET /v1/deployment_runs/{deployment_run_id}
GET /v1/deployments/{deployment_id}
```

By contrast, `deployments.list` covers a single route, `GET /v1/deployments`, which lists the deployments themselves. A caller holding `deployments.list` without `deployments.get` would get HTTP 403 on the run routes. All three predefined roles (`roles/claude.viewer`, `roles/claude.user` and `roles/claude.admin`) include `deployments.get`, so any of them can read runs.